Moda, a design plugin for Claude, lists eight tools beyond those whose names start with `brand_` or `canvas_`:

```
ask_expert
drive_delete
drive_organize
drive_tree
edit_apply
edit_read
export
file_list
```

Three of these share the `drive_` prefix and two share the `edit_` prefix. The remaining three, `ask_expert`, `export`, and `file_list`, do not share a prefix with any other tool in Moda's Claude marketplace listing.